**Q: Our main outcome is simply whether each patient succeeded or not. My understanding is that the clinical-trial-protocol skill goes with logistic regression there, and switches to Fisher's exact test for tiny counts. Have I got that right?**

That matches the skill. For a binary primary efficacy endpoint, the clinical-trial-protocol skill in Anthropic's anthropics/healthcare repository specifies logistic regression:

```
logit(P[success]) = Intercept + Treatment + [Covariates]
```

The protocol reports the odds ratio (OR) with a 95% confidence interval, a Wald or likelihood ratio p-value, the risk difference and the relative risk. As an alternative to the regression, the skill lists a chi-square test, or Fisher's exact test if counts are below 5.